**What "Creating tunnel tokens is turned off" affects and what it leaves alone**

**Creating tunnel tokens is turned off for this organization** appears to Owners in claude.ai when a Claude Enterprise organization doesn't allow new API keys. Connect tokens and setup tokens for MCP tunnels follow that same setting, so neither kind can be created. Tokens that already exist are unaffected until they expire. Ask your Anthropic account team how to allow new API keys, and do so before a connect token expires.